Win-back emails from a newsletter-drafting service should go to publishers who cut the connection themselves, and never to accounts that the company closed. The developer has been guessing from support tickets.

The user profiles endpoint in Claude Platform OAuth (beta) gives the reason. When `GET /v1/user_profiles/{id}` returns `connection_status.type` as `disconnected`, meaning the profile was linked and its connections have ended, `last_revoked_reason.type` says why.

A value of `revoked_by_admin` means that a member of the publisher's Claude organization with the Admin or Billing role unlinked the app. A value of `revoked_by_app_owner` means that the newsletter company's own organization or back end unlinked the customer. The email belongs to the first case.

These two reasons are examples, so other values can appear. The code should match `revoked_by_admin` explicitly and keep a fallback branch for anything it doesn't recognize.